ZDR (zero data retention) starts for an approved end customer at the point when the platform sends the customer's Claude API requests through its workspace with ZDR, and no earlier. End customers are the platform's customers who applied to Anthropic, and the platform should tell them about this timing. Coverage extends to the end customer's internal use alone. Requests that come from the end customer serving Claude to its own customers are kept in the workspace with 30-day retention.